**`CLAUDE_CODE_ENABLE_TODO_TOOLS` and split-pane teammates**

`CLAUDE_CODE_ENABLE_TODO_TOOLS=1` opts a Claude Code session in to the task-tracking tools, such as `TaskCreate` and `TaskList`. Claude Code doesn't pass a value exported in your shell to a split-pane agent team teammate, which is a separate process. To set it for the teammate as well, pass it through `--settings` at session start:

```bash
claude --settings '{"env":{"CLAUDE_CODE_ENABLE_TODO_TOOLS":"1"}}'
```

With the variable unset for the teammate and no `--tools` list or deny rule, the teammate has whichever task-tracking tools its own model has by default.